The default configuration of the CDK stack in anthropics/riv2025-long-horizon-coding-agent-demo, with 2 vCPU and 8 GB of memory, was estimated in the repository's infrastructure README at about $105 per month. ECS Fargate made up most of that at ~$85. EFS storage of 50 GB added ~$15, CloudWatch Logs ~$3, Backup ~$2 and Secrets Manager ~$0.40. The repository was built for the AWS re:Invent 2025 demo and has been archived, so the estimate is no longer updated.